**Evals for Claude**

Evals, short for evaluations, are systematic ways to test how well Claude performs on the specific types of tasks that matter to you. Running simple ones brings three benefits. They show where Claude adds the most value in your workflow, they reveal tasks for which you will need to provide more context or examples, and they build confidence in Claude's outputs for recurring tasks. Evals also help develop intuition for assessing what Claude produces.